Months after a migration, a new engineer notices that a connector's re-listing of tools still breaks thinking blocks on Claude Fable 5.1 and asks why nobody fixed it. A good report already answers: without the `inline-tools-2026-09-15` beta there was no natural append-only form, the cost was measured, and a `prefix_mismatch_behavior` value was picked. In Claude API preserved-thinking work, where thinking is bound to the conversation that produced it, a cause documented with its setting and its cost in this way is listed as "measured and decided".